Two mobile developers disagree about their app's connection to a FHIR test server. One wants the ability to renew access to be tied to the user's session, and the other wants it to persist. SMART on FHIR, the standard authorization framework for FHIR APIs, has a scope for each choice, and both appear in smart-auth.md, the authorization reference of the fhir-developer skill in Anthropic's Claude for Healthcare plugin.

Requesting either `offline_access` or `online_access` adds a `refresh_token` to the token response, so the field name is the same in both cases. The difference is the kind of token. With `offline_access` the refresh token is persistent, which suits the second developer. With `online_access` the refresh token is session-bound, which suits the first.